The Meeting SDK iOS 5-Minute Preflight Runbook, a file in the partner-built Zoom plugin for Claude, devotes its fifth check to cleanup and upgrade posture. It tells developers to leave the meeting and release SDK resources cleanly, and to remove listeners and subscriptions when a component or the app is torn down. It also says to re-check the quarterly version enforcement windows before release updates.